SPIFFE, the CNCF's workload identity standard, has more than one implementation, and Anthropic's federation for the Claude API is not tied to any single one. SPIRE is the open-source reference implementation. Several commercial products issue SPIFFE-conformant identities as well. Anthropic's condition for all of them is that the implementation emits OIDC-compatible JWT-SVIDs, the signed JSON Web Tokens that carry a workload's SPIFFE ID. The SPIFFE project site keeps a list of commercial software that implements the standard.